A Claude user who can't find a way to link bank accounts should check three things: plan, country, and timing. Account linking belongs to Personal Finance, a beta that Free, Team, and Enterprise plans don't get and that is offered only in the US. A Pro, Max, or Ultra subscriber in the US qualifies on any of four surfaces (the web, Claude Desktop, and the iOS and Android apps), yet the feature may still be missing for now, since Anthropic is releasing it gradually.